The `format` key inside `output_config` accepts a model class directly in the Claude Ruby SDK. For structured outputs, where Claude's response follows a JSON schema, the value is a subclass of `Anthropic::BaseModel`, passed as the class itself to `client.messages.create`. In this request to Claude Opus 5.6, the class is named `Output`:

```ruby
class Output < Anthropic::BaseModel
  required :city, String
end

message = client.messages.create(
  model: Anthropic::Model::CLAUDE_OPUS_5_6,
  max_tokens: 1024,
  messages: [{ role: "user", content: "Name a port city" }],
  output_config: { format: Output }
)
```